A cheese importer's IT team books an hour on Friday to connect its request-approval service to Claude. The developer asks what must be ready so that the hour isn't wasted.

The feature is Inference hooks, available to Claude Enterprise organizations, which hold prompts and tool calls until an AI security server allows or denies them. Two things must be in place.

The first is a person with the `organization:manage` permission in claude.ai. That means someone in the **Owner** or **Primary owner** role; inviting a colleague who holds **Admin** won't help, since that role lacks the permission.

The second is the server's endpoint, ready to accept verdict requests. Its URL must start with `https://` and use port 443, its host must be publicly routable, and a request must reach it without passing through a redirect.